**Questions and answers: web fetch error codes in Claude API logs**

The web fetch tool retrieves webpages and PDFs for Claude in Messages API requests. These questions concern the `error_code` values it reports.

*Every call returned HTTP 200. Why are some pages missing?*
A tool failure still yields a 200 response. The failure sits in a `web_fetch_tool_result` block whose content has the type `web_fetch_tool_result_error`. Claude is given that result and the turn goes on.

*How does `url_not_accessible` differ from `url_not_allowed`?*
The first means the fetch failed with an HTTP error. The second means the URL was blocked, either by domain filtering rules (your organization's settings included) or by restrictions on Anthropic's side. Examples of those restrictions are private addresses, `robots.txt`, and URLs that look like they hold a credential you did not supply.

*And `url_not_in_prior_context`?*
As a security measure, a URL must have appeared earlier in a user message, a client-side tool result, or a prior web search or web fetch result. This code appears when it did not, or when it appeared only in origins excluded by the tool's `url_sources` parameter.

*Is `too_many_requests` the same as `max_uses_exceeded`?*
No. `too_many_requests` reports an exceeded rate limit. `max_uses_exceeded` reports that the maximum number of web fetch uses was passed.

*Which codes point to a badly formed address?*
`invalid_tool_input` covers invalid input, including a malformed URL or a scheme other than HTTP or HTTPS. `url_too_long` applies once a URL exceeds 250 characters.

*What does `unavailable` mean?*
It signals an internal error.